New runs can go on starting indefinitely, triggered by a schedule or a GitHub event, for a Claude Enterprise user who has been shut out by IP address. That user is unable to open or edit the tasks in the Claude apps while on an unlisted network. Cloud scheduled tasks in Claude Code, Cowork, and the unified Claude experience all behave this way, a known limit of the beta IP allowlist.